A scientific programmer is replacing an old simulation tool. Its output contains run timestamps and floating-point numbers, so a plain diff of old and new files would always complain. She wants a comparison that is strict and still usable.

Where the legacy code can run, `modernize-verify` in the Code Modernization plugin for Claude Code runs old and new code on the same inputs, and a script compares every byte. Only fields that must vary, such as timestamps and generated ids, are masked, meaning left out of the match. Every masked field is listed in the result, so she can see what was excluded. Floating-point output can be compared within a declared tolerance. If a difference remains and a person decides to accept it, that difference is recorded with the reason.